`ENABLE_CLAUDEAI_MCP_SERVERS` is an environment variable that, when set to `false`, turns off claude.ai connectors for a single Claude Code session. It works alongside the `disableClaudeAiConnectors` setting, which turns off the connectors that Claude Code fetches itself when any settings file sets it to `true`. Once either one has turned the connectors off, the other has no power to turn them on again.